**Q: My parser takes the first content block of the response as the answer. That broke on Claude Haiku 5.5, and I never asked for thinking. What happened?**

Claude Haiku 5.5 turns adaptive thinking on by default, so the model may think even when your Claude API request never mentions it. In that case the response can open with a `thinking` block, or several of them, and the answer comes later. Position is therefore unreliable. Skipping exactly one block isn't safe either, since there may be none or more than one. Loop over the content blocks, inspect each block's `type` field, and choose the ones you want by that value instead of by index.